A script that writes Claude Enterprise downloads to disk should clean each name first: strip it to the base name, restrict it to characters the filesystem handles safely, and reject it if it starts with `.` or `-`. These checks hold no matter where the Compliance API supplied the name, whether the `filename*` header value or the `filename` field in a chat messages or Get file metadata response.